A concert-ticketing company calls Claude from a TypeScript storefront, a Java billing service, a PHP admin panel and a C# kiosk app. A platform engineer has tracing notes from a Python prototype and must translate the setting names for each team.

In the Anthropic TypeScript, Java and PHP SDKs, the OpenTelemetry options are camelCase: `openTelemetry` is the client option, `traces.contentMode` includes prompts and responses in spans (trace records), `traces.maxContentBytes` sets the per-span content limit, `conversationId` links calls, and `tracerProvider` chooses which provider receives the spans.

The C# SDK capitalizes them as `OpenTelemetry`, `Traces.ContentMode`, `Traces.MaxContentBytes` and `ConversationId`. The kiosk team has two further differences to note. C# picks the tracer provider with `AddSource("com.anthropic.sdk.csharp*")`, and it lacks the `propagation` option that the other SDKs use to stop trace context and baggage headers.